**I assume AgentMail always sends immediately, so there's no way for an agent to prepare an email and schedule it. Correct?**

That's mistaken. The AgentMail connector for Claude, which gives AI agents their own email inboxes, supports drafts, and sending a draft comes with scheduling. An agent can create, list, read, update, send and delete drafts. It writes one with `create_draft`, lists drafts with `list_drafts` and reads one with `get_draft`. Edits go through `update_draft`. The draft is sent with `send_draft`, and one that is no longer wanted is removed with `delete_draft`. An email can therefore be written first, revised, and then sent on a schedule.